`statuses=["idle"]`, passed with an `agent_id` to `client.beta.sessions.list` in the Python SDK, selects one agent's idle sessions on a self-hosted Claude Managed Agents server. Calling `client.beta.sessions.update` on each one with nothing but the session ID resets its idle time, and the loop prints the `updated_at` that comes back:

```python
client = Anthropic()

for session in client.beta.sessions.list(
    agent_id="agent_local_011CYm1BLqPXpQRk5khsSXrs", statuses=["idle"]
):
    print(session.id, client.beta.sessions.update(session.id).updated_at)
```

Run the loop as an administrator. If the agent is paused, run it only once the status is `paused`, immediately before unpausing.